A recipe-planning app saves its outgoing Claude API requests in a `captures/` folder, one conversation per file. Its developer started writing a loop to resend them and see whether Claude Fable 5.1 loses earlier reasoning. Preserved thinking on that model binds each `thinking` block to the preceding conversation, and the probe `drop_block_probe.py` already replays captures against that check.

```text
python3 shared/preserved-thinking-migration/drop_block_probe.py captures/ --dry-run
python3 shared/preserved-thinking-migration/drop_block_probe.py captures/ --yes --count-tokens --mode error
python3 shared/preserved-thinking-migration/drop_block_probe.py captures/ --yes --json probe.json
python3 shared/preserved-thinking-migration/drop_block_probe.py captures/ --yes --mode error
```

The first command validates the capture, prints the plan and sends nothing. The second is the free pass on the token-counting endpoint, where 400s mark the breaks. The third is the `drop_block` replay, in which failing blocks are removed instead of rejected. The fourth replays with `prefix_mismatch_behavior` set to `"error"`, which yields the 400 text.